**At what point does the real secret replace the placeholder in a Claude Managed Agents vault credential, and can the model ever end up seeing it?**

The swap happens on the way out. With an environment variable credential in a vault, sandbox code holds a placeholder, and Managed Agents (beta) inserts the real secret only in outgoing HTTPS requests to hosts that the credential allows. Set the credential's `networking` to `unrestricted` and that widens to any host the environment lets the sandbox reach. The model can get at the secret if a service returns it; an endpoint that echoes request headers back is the typical case. This credential type isn't available with self-hosted sandboxes.